An API that answers with HTML where JSON was expected is a signal to re-check route mapping or the proxy in a Zoom UI Toolkit deployment. Apps deployed under a basePath or subpath also need their API route URLs and asset paths verified. Both points belong to "Confirm Deployment Paths", a step in the UI Toolkit 5-Minute Preflight Runbook from the partner-built Zoom plugin in anthropics/knowledge-work-plugins.